**Q: We review everything through pull requests. Can changes to the answers Claude Tag gives in our triage channel go through the same process?**

They can. Keep the runbook, your team's document of settled answers, as a skill in a skills repository. That is a git repository which an Owner registers and attaches to the Slack channel.

Each change then goes through review as a pull request, and a merged pull request syncs the update to your organization automatically. You don't have to write the change by hand either: anyone in the channel can ask Claude to draft that pull request.